A library's reading-list generator has an agent draft annotated book lists, and an automatic reviewer judges each result. The developer hoped the reviewer would open publisher pages to confirm titles, and keeps loosening the site list to make that happen.

No list change will do it. In outcome-driven sessions of Claude Managed Agents (beta, header `managed-agents-2026-04-01`), the grader runs without `web_search` and without `web_fetch`. This holds whatever the values of `allowed_domains`, `blocked_domains`, `max_content_tokens`, or `user_location`. Those settings shape what the working agent's web tools can do, and they give the grader no web access.

The developer can restore the tighter list, since widening it only affected the drafting agent. Any check that requires loading a publisher page or running a search has to happen somewhere other than the grader.